**Q: My company blocks `/feedback` in Claude Code. Can I get around it with `/bug` or `/share`?**

No. When your organization's policy doesn't allow product feedback from Claude Code, all three commands (`/feedback`, `/bug`, and `/share`) answer with the "is disabled by your organization's policy" message. The message names whichever command you typed at the prompt. For `/feedback` it reads:

```text
/feedback is disabled by your organization's policy. To report a bug, open an issue at https://github.com/anthropics/claude-code/issues. Issues are public, so leave out anything confidential.
```

You may also see only the first sentence, with no link. To report a bug anyway, open an issue at that GitHub address and leave out code, transcripts, and anything else confidential, because anyone can read it.